Autosheet, a Google Sheets plugin in the Claude marketplace, applies AI to spreadsheet data row by row, in bulk. Its listing names five uses. It classifies large datasets. It enriches and categorizes product catalogs for e-commerce and merchandising. It generates, rewrites and translates content at scale for SEO and localization. It enriches and scores leads for sales outbound through bulk web search. Finally, it cleans, standardizes and deduplicates messy data.